**Q: I changed into the Claude API skill's folder to run the report script, and now it can't see my eval results. What's the right invocation?**

Stay in your project and spell out the skill's base directory. Script paths are relative to the skill, while the flow directory `.claude/hillclimb/<flow>/` is relative to your project, so `cd`-ing into the skill breaks the second path.

```bash
R="<base directory>/shared/evals/report"
B="$R/build-report.mjs"; [ -f "$B" ] || B="$R/build-report-lite.mjs"
node "$B" .claude/hillclimb/<flow>/
```

Replace `<base directory>` with the "Base directory for this skill" shown when the skill loaded. The second line picks the full builder if that file exists there and falls back to the lite builder otherwise. `bun` can replace `node` if that is the runtime on your PATH.